**Tax Season Organizer: corporate payees**

The `tax-season-organizer` skill in Anthropic's small-business plugin notes that corporations generally do not need a 1099-NEC, the form it flags for payees paid USD 600 or more for services. It counts as corporations those labelled Inc. or Corp. and any LLC taxed as a C or S corp. The skill treats this exemption as a judgment call. Claude is told to note it and flag the payee for the accountant's confirmation, and the guardrail reads "Note it; don't auto-exclude."